**Q: I put my skill in `my-first-plugin/.claude-plugin/skills/`, since that folder looked like the place for plugin content. Claude Code doesn't pick it up. Why?**

That folder is reserved for a single file. In a Claude Code plugin, `.claude-plugin/` holds only `plugin.json`, the manifest that names and describes the plugin. Components saved inside it don't load.

Skills and other components go directly under the plugin root, the plugin's own directory, next to `.claude-plugin/`. These commands create both locations correctly:

```bash
mkdir -p my-first-plugin/.claude-plugin
mkdir -p my-first-plugin/skills/hello
```

Save the manifest as `my-first-plugin/.claude-plugin/plugin.json`, then move your skill out so that it sits at a path like `my-first-plugin/skills/hello/SKILL.md`.